**Validating tools without rejecting valid ones**

When a developer adds name checks to a Model Context Protocol (MCP) client, those checks should not turn away a tool that its server named correctly. Validation is permitted, but any name matching the specified format is expected to pass. A client rule stricter than that format could wrongly reject conforming tools. The standard to validate against is the tool name format given in the MCP specification.